**Q: We sell a SaaS product built on Claude. Sales keeps asking what we can pass through to customers: the bill, the safeguards, priority capacity?**

The first two have Messages API features aimed at your customers. Linked billing lets them pay for the Claude usage in your product through their own Claude organization. Enterprise Frontier Safeguards for customer traffic lets your company offer Enterprise Frontier Safeguards (Zero Data Retention on Claude's most capable models) to its customers, with two gates: your company must be approved, and each customer must be eligible.

Priority capacity is a separate matter. Service tiers let a request use the Priority Tier capacity of your own organization.